**Q: Session log is full of searches, fetches and grader events. How do I filter to one file?**

When looping over a Claude Managed Agents (beta) session log in Python, skip an event if it isn't a tool call or if your file name isn't in its `file_path` input. Then branch on `ev.name`, the tool's name.

```python
BETAS = ["managed-agents-2026-04-01"]

for ev in client.beta.sessions.events.list(session.id, limit=1000, betas=BETAS):
    if ev.type != "agent.tool_use" or "brief.md" not in str(ev.input.get("file_path", "")):
        continue
    if ev.name == "write":
        print("write")
    elif ev.name == "edit":
        print("edit")
```

Replace `"brief.md"` with your file name; `client` is an `anthropic.Anthropic()` instance and `session` is your session. The `""` default means tool calls without a `file_path` input are skipped as well.